Before an annual meeting, Hana, a grants manager at a housing nonprofit, has to pull donation data out for a report. She would also like to upload a file and set up a filtered view of the records.

The Chariot plugin for Claude lists tools in all three areas. For exports there are `create_export`, `get_export` and `get_export_download_url`, which go with the plugin's stated ability to export data for reporting. For uploads the list shows `create_asset_upload_url` and `finalize_upload`. For filters it shows `create_filter_view` and `delete_filter_view`. Hana's report points to the three export tools, her file to the two upload tools, and her filtered view to the filter pair. She would reach them by adding the plugin to Claude and connecting her organization's Chariot account.